**Our monitoring only alerts on 4xx and 5xx from the Claude API. Will that catch requests that a safety classifier declines?**

It won't. On the Claude Messages API, a classifier's decline is called a refusal, and it comes back as HTTP 200 with this field:

```json
{ "stop_reason": "refusal" }
```

Status-code alerts therefore count it as a success. Add a separate check on `stop_reason`, which is the field to test. Avoid inferring a refusal from `content`, because it may be empty or may hold partial output. Don't rely on `stop_details.category` or `stop_details.explanation` either, since both are `null` when the refusal matches no named category.